**When two Claude Code settings sources define the same marketplace name**

Suppose `your-marketplace` is defined twice in Claude Code: once in a lower-precedence settings source and once in the organization's policy. Claude Code does not combine the `source` from one definition with other fields from the second. One definition takes the place of the other whole, and the one that remains is the entry under `extraKnownMarketplaces` in managed settings.